A connect token is what `tunnel-client`, the tunnel client in a Claude Enterprise MCP tunnel, uses to open its connections to Anthropic. Those connections are outbound: they start inside the organization's network, and the client stays connected afterward. When a member uses the custom connector in claude.ai, Claude's request for the private Model Context Protocol (MCP) server comes in over that standing connection.